A two-person startup runs an agent on the Claude API that reads long product manuals to answer repair questions. Token counts are climbing, and Tomás plans to switch on every space-saving option at once.

The Claude Cookbook on context engineering (March 20, 2026) recommends starting with the one feature that matches the bottleneck actually being observed. Compaction, tool-result clearing and memory each add configuration to tune and interactions to understand.

Tomás should first look at what fills the context window. In his case it is manual text returned by a file-reading tool, which the agent can fetch again. That points to tool-result clearing (`clear_tool_uses_20250919`, beta header `context-management-2025-06-27`), which replaces old tool results with a short placeholder. A long dialogue would point to compaction (`compact_20260112`, beta header `compact-2026-01-12`), which summarizes the window. Findings lost between sessions would point to the memory tool (`memory_20250818`, no beta header).